**For Claude's user profile webhook events, my plan is to set a flag on "opened" and clear it on "resolved". Any race conditions to worry about?**

Yes, events might arrive late or out of order, so flipping a flag by arrival order can leave you with the wrong state. For both `user_profile.enforcement_action_opened` and `user_profile.enforcement_action_resolved`, retrieve the profile with `GET /v1/user_profiles/{id}`, using the event's `data.id`, and act on its current state.

That read is dependable because an event is sent only after the profile shows the change. The profile you retrieve reflects that change or a later one. These events belong to organization webhooks, which are in beta on the Claude API (header `webhooks-2026-10-07`). Delivery of user profile events isn't live, so Anthropic doesn't send them, but you can build the handler this way.